Turning chat off, restricting it to public messages or opening it fully in a Zoom Video SDK for Web session is reserved for the host. The host selects `ChatPrivilege.NoOne` to disable chat, `ChatPrivilege.EveryonePublicly` for public only, or `ChatPrivilege.All` to allow all chat, and applies the choice through `chatClient.setPrivilege(...)` on the chat client.

```javascript
import { ChatPrivilege } from '@zoom/videosdk';

// Host only: public messages, no private ones
await chatClient.setPrivilege(ChatPrivilege.EveryonePublicly);
```